Claude Managed Agents vaults, the secure store for environment variables and credentials, handle key changes in one place. To change a key, a developer updates it in the vault. Sessions already running pick up the new value on their next call.